`morning-plant-pulse`, in the Claude for Manufacturing plugin, chooses its reporting dates without asking, because nobody is there at 4am to answer. Claude takes the production-day range from the `## Plant context` configuration block and says which it used. With no Plant context at all, it uses the latest complete production day in the exports, says so in the freshness banner, and lists "no plant profile" among the gaps. It never picks today's date, which has no data. The skill reasons that a run blocked on a question produces nothing, which is worse than a partial report because the gap is only discovered at the meeting.